**New session every time the instructions change?**

*Whenever our app needs the agent to follow different high-level guidance, we throw the session away and create another one. It feels wasteful. Does Claude Managed Agents offer anything better?*

It does. Claude Managed Agents (in beta, header `managed-agents-2026-04-01`) accepts a `system.message` event on an existing session, and that event gives the agent privileged system-level context without starting over. The guidance applies to the turn the event accompanies and stays in force for every turn after it, so one send covers the rest of the conversation. The condition is model support: the agent's primary model has to support mid-conversation system messages, and the API rejects the event when it doesn't.